**Replacing a reasoning slider**

A tax-season bookkeeping app has an admin slider labeled "reasoning tokens". It was built for an earlier Claude model, where the number fed the `budget_tokens` setting. The developer is moving to Claude Opus 5.6 and wonders what range the slider should cover, and whether zero should switch reasoning off.

Neither question applies. The manual `budget_tokens` mode is called extended thinking, and it belongs to earlier models. Claude Opus 5.6 uses adaptive thinking, in which the model itself decides how much to think, and on this model it is always on.

The control that remains is the effort parameter, which steers how deeply the model thinks. On the Claude API its default for `claude-opus-5-6` is `medium`. The developer can drop the token slider and the off position, begin at the default, and expose effort as the admin setting instead.